After a hill-climb aimed at something other than cost or latency, such as the quality score, a Claude-powered app may still be more expensive or slower than its developer wants. The next step examines spending or elapsed time as its starting point instead of failing eval cases, and it keeps the same eval as confirmation that quality has not dropped. For spend, that workflow is `/claude-api cost-optimize`; for speed, it is `/claude-api latency-optimize`.